# Design note: the confirmation panel after denying a request

Our admin tool denies pending spend limit increase requests through the Claude API's Deny Spend Limit Increase Request endpoint. It then shows a confirmation panel built from the returned `SpendLimitIncreaseRequest` object. This note fixes which field feeds each line.

**"Requested by" and "Decided by."** The submitter of the increase request comes from the top-level `actor`. Whoever approved or denied it comes from `resolved_by`. Because `resolved_by` can be `null`, the panel leaves that line out when there is no value.

**The spend block.** It is drawn from `spend_summary`, a `SpendSummary` row reporting the member's effective limit, and is hidden when `spend_summary` is `null`.

**Money formatting.** The panel never hard-codes a dollar sign. The summary's `currency` holds the ISO 4217 code of the organization's billing currency, and it is the unit for both `amount` and `period_to_date_spend`. Those two strings are expressed in the minor unit of that currency, which is cents for USD.

**Period label.** The caption beside the figures uses the `period` inside `spend_summary`, since that is the period for which the row's effective limit and spend are reported.

**Automatic raise badge.** The `auto_raise` field mirrors the automatic raise of the limit identified by `spend_limit_id`. Two conditions must both hold for it to be non-null: `source` must be the member's own per-user limit, with type `user`, and that limit must have an automatic raise. The badge appears only when `auto_raise` has a value. A member whose effective limit comes from any other kind of `source` gets `null` here, so the panel shows no badge for that member.